A managed care analyst at a hospital system is asked which of its many insurer agreements contain a particular termination clause. His manager wants every answer traced to the document it came from.

Anthropic's Claude for Healthcare plugin has a skill named `contracts`, at `skills/contracts`, that answers questions across a corpus of contract documents with verified citations. Two parts of that description fit his case: the question runs over the whole collection of agreements, and the answer carries citations that have been verified. The skill is listed for payers and providers, so an insurer's team on the other side of the same agreements is also an intended audience. It arrives with the single plugin install and loads only when relevant. The plugin is experimental and provided as-is for evaluation against test or sandbox systems.